**Picking up yesterday's session without rebuilding it**

A user closes a coding session and returns the next day. If the app regenerates the system prompt or tool definitions with different values, Claude's earlier thinking can become invalid on preserved thinking models such as Claude Sonnet 5.6, and the Claude API can answer with a 400 error. The safe design keeps a record of the requests and responses and replays their contents unchanged. Resuming is simply the next request, with the same `system`, `tools`, and prior `messages`.